**Q: Hit the cap on Claude OpenTelemetry destinations. I'll disable a staging one to make room, yes?**

That won't work. A Claude organization can have 10 destinations (the OTLP endpoints that receive Claude API spans), and disabled ones count toward the 10. To make room, remove one with **Delete**, found in the **More actions** menu on the destination's Console page.

You may also need fewer destinations than you think, since a single one can cover many workspaces. You can select up to 1,000 workspaces for a destination. There's also the **All** option, which covers every workspace in the organization, including the Default Workspace and any created later.